Two errors are possible when rating the license risk of a dependency, and they do not cost the same. Flagging too many packages can be undone, since the reviewing attorney trims the list. Rating the risk too low cannot: shipping on the assumption that an unclear license is permissive turns into a source-disclosure obligation or an injunction months afterward. That is the reasoning of the oss-review skill in Anthropic's claude-for-legal repository (ip-legal plugin), which labels over-flagging a "two-way door" and under-classifying a "one-way door."